**Q: We've been careful never to touch earlier turns so our thinking blocks stay valid. Now we want to change `model` halfway through a Claude API conversation. Doesn't that count as editing the conversation?**

No. The prefix check verifies that the conversation before a replayed `thinking` block is unchanged, and it works from the conversation record in the block's `signature`. The request's `model` field is not part of that record. Changing it is therefore not an edit, and a model switch by itself never fails the prefix check.

The signature does record the producing model, but a different test uses it: the model check, which asks whether the current model reads that model's blocks. Moving from `claude-opus-5` to `claude-fable-5-1` with an untouched history raises only that question.